**Measuring how many tokens an agent run consumes**

Finding the total token use of a multi-turn agent built on the Anthropic Python SDK's beta tool runner takes two counters and some addition inside the loop. Every turn yields a Claude message, and its `usage` attribute holds the figures for that turn: `input_tokens` for what Claude received and `output_tokens` for what it produced. This is the method behind the per-turn and cumulative numbers in the Claude Cookbook's November 24, 2025 tutorial on context compaction.

```python
# runner comes from client.beta.messages.tool_runner(...)
total_input = 0
total_output = 0
for message in runner:
    total_input += message.usage.input_tokens
    total_output += message.usage.output_tokens

print(f"Total tokens: {total_input + total_output:,}")
```